**Q: Our org just turned on Trusted Devices. How do I actually enroll my phone and browser for Remote Control?**

Enrollment happens through signing in. The first time you use a device for Claude Code Remote Control, you might be prompted to sign in again through your normal flow, including SSO if your organization configured it. That sign-in enrolls the device.

You may also never be asked. Claude Desktop and the Claude mobile apps can enroll the device when you sign in. A browser can enroll when you open a Remote Control session within minutes of signing in. And if claude.ai accepts a browser's device-bound sign-in, which ties the sign-in to a key stored on the computer, you might not be prompted in that browser at all.